# Decision Guide: External Key and Federation Issuer Methods in the Anthropic Go SDK

External keys and federation issuers are two organization-level resources in `anthropic-sdk-go`. The first is served by `client.Organization.ExternalKeys` under /v1/organizations/external_keys, and the second by `client.Organization.Federation.Issuers` under /v1/organizations/federation_issuers. Their methods mostly run in parallel, with two differences.

**To create one,** call `New(ctx, body)`, which is a POST to the collection path. The body is an `anthropic.OrganizationExternalKeyNewParams` for a key or an `anthropic.OrganizationFederationIssuerNewParams` for an issuer.

**To see what exists,** call `List(ctx, query)`, a GET on the collection path. Either service answers with a `*pagination.PageCursor`, of `anthropic.ExternalKey` or of `anthropic.FederationIssuer`.

**To read one,** call `Get` with the context and the ID, and no params. It sends GET to the collection path followed by `/{external_key_id}` or `/{federation_issuer_id}`.

**To change one,** call `Update(ctx, id, body)`, which uses POST on that same single-resource path. Keys take an `anthropic.OrganizationExternalKeyUpdateParams`, and issuers take an `anthropic.OrganizationFederationIssuerUpdateParams`. `New`, `Get` and `Update` all return the resource itself, as `*anthropic.ExternalKey` or `*anthropic.FederationIssuer`.

**To delete or archive one,** pick the method by resource. An external key has `Delete(ctx, externalKeyID)`, a DELETE request returning `*anthropic.OrganizationExternalKeyDeleteResponse`. An issuer has no `Delete` and uses `Archive(ctx, federationIssuerID)`, a POST to /v1/organizations/federation_issuers/{federation_issuer_id}/archive that returns `*anthropic.FederationIssuer`.

**To validate one,** use `Validate(ctx, externalKeyID)`, which exists for external keys and not for issuers. It posts to /v1/organizations/external_keys/{external_key_id}/validate and returns `*anthropic.OrganizationExternalKeyValidateResponse`.

```go
gone, err := client.Organization.ExternalKeys.Delete(ctx, externalKeyID)
archived, err := client.Organization.Federation.Issuers.Archive(ctx, federationIssuerID)
```